**Study note: what "improve" means for the MCP Infrastructure Working Group**

Two of the initial deliverables of the Model Context Protocol (MCP) Infrastructure Working Group begin with the word "improve." The first concerns provisioning of accounts, email, and permissions. The second concerns MCP's planning, voting, and meeting services, which the group is to improve together with their current owners. The success criteria in the group's charter show how such improvement can be recognized, and three of them are compared here.

**Less time and fewer steps.** A routine request should be completed sooner and involve less manual work. The group does not assume that automation achieves this. It measures time and manual steps before automating and again afterward.

**One set of rules.** Roles and approval rules should be the same across the supported systems and be applied consistently. A faster way to grant permissions that applied different approval rules from one system to the next would miss this criterion. The group implements these rules and does not write them, since governance policy and voting rules are outside its scope.

**Actual use.** Maintainers should turn to shared workflows when they carry out common tasks. The group follows two signals here, namely adoption of the workflows and their failures.

Applied to account provisioning, the three criteria become three questions. Did requests get quicker and less manual by measurement, did the approval rules match those in other supported systems, and did maintainers use the workflow?